Polling the Zoom REST API and repairing the projection (the stored meeting state built from events) is how an integration recovers when a webhook never arrived. Detection comes first and relies on reconciliation lag, which reveals meetings whose state has fallen behind. The Zoom plugin's reference "Distributed Meeting Creation and Event Processing with Fallbacks", in the anthropics/knowledge-work-plugins repository, gives this sequence in its fallback matrix for the failure "Missing webhook event".